# How to connect your Claude account for Claude Tag DMs in Slack

Claude Tag is Claude working inside Slack, where you reach it by mentioning `@Claude`. A one-to-one direct message (DM) with Claude runs on your own Claude account instead of the organization's agent, and it uses the connectors on your account instead of the connections configured for channels. That makes the account link the first thing to check when Claude answers in channels but DMs don't work.

## Steps

1. Send `@Claude` a DM. If your Claude account isn't connected, Claude prompts you to connect it.
2. Select **Connect Claude account** in Slack. Your workspace is tied to a Claude organization, and the link opens claude.ai already pointed at that organization.
3. If the page is titled **Can't access this organization**, read the address shown after **Signed in as**.
4. When that address isn't your work claude.ai account, select **Sign in with a different account** on the same page and sign in with the work account. Go back to Slack and select **Connect Claude account** again.
5. When the address is already your work account, ask your Claude admin to check that you're a member of the organization. Then select **Connect Claude account** once more.

## Why the error page appears

The page in step 3 carries this message:

> You don't have access to this organization or it doesn't meet the requirements for Claude for Slack. Contact your organization admin to request access.

Its most common cause is the browser session: the claude.ai account signed in on the browser where the link opened doesn't belong to the organization connected to your Slack workspace.

The Claude admin in step 5 is whoever manages your organization's Claude account at claude.ai, and is often a different person from your Slack administrator.